The Slack MCP, an integration that connects Claude Code to Slack, supports a very short bug-fixing workflow: enable it, paste a bug thread into Claude, and say "fix", with no context switching. Two other prompts from the Claude Code team follow the same style. Say "go fix the failing CI tests" without micromanaging how, or point Claude at docker logs to troubleshoot distributed systems.